Priya runs support for a small online furniture shop and wants to prototype an AI agent that answers customer questions, but she has never set up such a project from an empty folder. The `/new-sdk-app` slash command is meant for this. It belongs to the agent-sdk-dev plugin, also called the Agent SDK Development Plugin, in Anthropic's claude-plugins-official repository on GitHub. The command creates and sets up a new Claude Agent SDK application in TypeScript or Python.

It accepts one optional argument, `[project-name]`. Priya can supply a name up front or leave it out:

```bash
/new-sdk-app customer-support-agent
```

```bash
/new-sdk-app
```

With no name given, the command asks her for one during its interactive questions.